Under the feature Plugins and the Individual account type, Anthropic's changelog has an entry aimed at verified K-12 educators in the US. The product named on that entry is Claude. Its subject is Claude for Teachers, which Anthropic announced as free for those educators and which includes a library of teaching skills and a link to evidence-based curricula.